`betaZodTool`, exported from `@anthropic-ai/sdk/helpers/beta/zod`, defines a tool for the beta tool runner in the Claude TypeScript SDK. It takes a `name`, a `description`, an `inputSchema` written in Zod and a `run` function. On SDK 0.136.0 and later it also accepts `eager_input_streaming: true`, which streams the tool input as Claude generates it.

```typescript
import { betaZodTool } from "@anthropic-ai/sdk/helpers/beta/zod";
import { z } from "zod";

const getWeather = betaZodTool({
  name: "get_weather",
  description: "Get current weather for a location",
  inputSchema: z.object({
    location: z.string().describe("City and state, e.g., San Francisco, CA"),
  }),
  run: async ({ location }) => `72°F and sunny in ${location}`,
  eager_input_streaming: true,
});
```